A typo in a domain, or an ID copied from the wrong place, does not have to stay in an MCP tunnel deployment for Claude Enterprise. The tunnel stack's setup component saves these values, and an operator who notices the error later can fix what was saved. The Claude Enterprise MCP tunnel reference covers this case under the name "Wrong domain or ID," whose purpose is to correct the value that setup stored.